**Three ways to change your own campaigns in the AdWhispr Ads & Marketing Agent plugin**

The AdWhispr Ads & Marketing Agent plugin, listed in the Claude marketplace, lets people launch, manage and optimize their own ad accounts from chat and also research any brand's ads. Three of its included items deal with improving ads that are already running. The table compares them as the plugin's listing describes them.

| Item | Starting point | What it changes | Stated check before changes |
|---|---|---|---|
| `ads-manager` | It reads what is spending and converting and finds the leak. | It makes "the one change that matters." | It shows a preview before anything applies. |
| `budget-reallocation` | It works from evidence. | It moves budget from losers to winners. | It requires explicit approval. |
| `campaign-review` | It begins with real performance numbers. | It makes the budget, pause, resume and targeting changes that follow. | The listing's visible description names none. |

The items differ in what they act on. `ads-manager` is described in terms of the user's ad accounts, and it narrows its reading down to one change. `budget-reallocation` concentrates on where money goes, and it suits cases such as a user asking where to shift budget or wanting to scale what works and cut what does not. `campaign-review` is described in terms of the user's campaigns, which it reviews, manages and optimizes, and it lists four kinds of action: budget, pause, resume and targeting changes.